At a small bike-rental company, a developer created the support agent from his laptop, pushed only the agent file, and left the generated JSON file out as clutter. Now a colleague's fresh checkout plans to create the agent a second time.

The missing file is `claude-lock.json`, the lockfile written by `ant apply` (`ant` CLI 1.30.0 or later). It maps each resource file to the ID of the Claude API resource it created. The next run depends on it to find existing resources, whether that run happens on a developer's machine or in CI. The fix is to commit it next to the resource files:

```bash
git add agents/support.md claude-lock.json
git commit -m "Track support agent and lockfile"
```

The lockfile has a second use. When the app needs to start a session, the agent's ID is in the `id` field of that agent's entry.